Olena, an account manager at a travel agency, opens Claude Desktop on Monday and finds an unfamiliar button. She messages the help desk to ask whether she needs a key from someone, and whether she will have to log in every morning.

Her company has deployed single sign-on for its LLM gateway, so she needs no shared API key. The **Sign in with your organization** button opens the company's sign-in page in her browser, which for her employer is the Microsoft Entra page, and she uses her own work account there.

After that, Claude Desktop keeps her signed in and refreshes the token in the background. If the session is revoked, or it expires under the tenant's policy, the app shows a **Sign in again** prompt. That prompt reopens the sign-in page in the browser, where Olena logs in once more.